**Can a repo's git config trick Claude Code's auto mode into seeing a clean tree?**

*Curious about this one: some repositories set `status.showUntrackedFiles=no`. Would auto mode's git status check then think nothing is untracked and call the working tree clean?*

That gap was closed in Claude Code 2.1.236, released August 19, 2026. The release improved auto mode so that its git status check can no longer be fooled by a repository's `status.showUntrackedFiles=no` setting into reporting a clean tree. If you work in repos that use this setting and rely on auto mode, confirm with `claude --version` that you are on 2.1.236 or a later version.